Halfway through a feature, with staged changes and edits she has not committed, Ingrid wants fixes drafted for a few security holes. She worries the process will scramble her unfinished work, and she also doubts that whatever writes a fix should be the one to judge it.

The Claude Security plugin for Claude Code addresses both worries. Each fix is developed away from her working tree, in a scratch copy of the repository, and her own checkout and git index are never touched.

After that, agents independent of the one that wrote the fix review it. Their review includes checking the project's tests against the change and taking a fresh look at the diff on its own terms for anything new it might introduce. Ingrid starts this with the "Suggest patches" job from the `/claude-security` menu.